Ines built a server that lets an assistant assemble bookshop orders. A customer returned after a long weekend, the assistant passed along the old basket identifier, and the server answered with an empty result that explained nothing.

Her identifier is a state handle, a string that a Model Context Protocol (MCP) creation tool returns and later calls pass back. The non-normative guidance in MCP specification version 2026-07-28 says a call against an expired or unknown handle should return a tool execution error that says so. The model can then recover by creating a new handle. A tool execution error is reported in the tool result with `isError: true`, so Ines writes her own message in that shape:

```json
{
  "jsonrpc": "2.0",
  "id": 4,
  "result": {
    "resultType": "complete",
    "content": [
      {
        "type": "text",
        "text": "Basket bsk_a1b2c3 is expired or unknown. Call create_basket to start a new one."
      }
    ],
    "isError": true
  }
}
```